**Q: If my hookify rule uses `API_KEY\s*=`, it catches the assignment whether or not there's a space before the equals sign, right?**

Yes. `\s*` means zero or more whitespace characters, so the regex matches both "API_KEY=" and "API_KEY =". It is one of five example patterns in the writing-hookify-rules skill of the hookify plugin (anthropics/claude-plugins-official):

```
rm\s+-rf         Matches: rm -rf, rm  -rf
console\.log\(   Matches: console.log(
(eval|exec)\(    Matches: eval( or exec(
chmod\s+777      Matches: chmod 777, chmod  777
API_KEY\s*=      Matches: API_KEY=, API_KEY =
```

The `rm` and `chmod` examples use `\s+` instead, which means one or more, so they accept a single space or several. In `(eval|exec)\(`, the `|` means OR and the final `\(` is a literal opening parenthesis.